Budget allocation, channel selection, content calendar creation, campaign frameworks and success metrics are grouped in Anthropic's Marketing plugin under the skill called `campaign-planning`. Guidance on the writing itself is kept separately: headline formulas, advice on calls to action (CTAs), SEO fundamentals, templates for each content type and best practices for each channel make up the skill named `content-creation`.